**Q: So the `ant` CLI inside the MongoDB cookbook's sandbox image handles heartbeats and the tools itself, and the Dockerfile just sets it up?**

Yes. The `Dockerfile` for the self-hosted sandbox in the MongoDB Atlas cookbook for Claude Managed Agents defines the per-session image. It pins a version of the `ant` CLI, sets `WORKDIR /workspace`, and uses `ENTRYPOINT ["ant","beta:worker","run", …]`. From there the CLI takes over. It owns the heartbeat, backlog reconcile, SSE (server-sent events), the built-in toolset of `bash`, `read`, `write`, `edit`, `glob` and `grep`, and the force-stop of the work item when it exits.